A monthly AI showcase, where pilot teams present their work, is the example of structured cross-functional learning given in Anthropic's Enterprise AI Transformation Guide for Life Sciences. The guide says these sessions should include live demonstrations in scientific or regulatory workflows and before-and-after comparisons of documentation time or analysis speed. They should also include open discussion of the validation approaches and safety considerations discovered along the way.